**Q: The "net income" line in a Zoho Books report from the Small Business plugin comes straight from Zoho's P&L, I take it?**

It does not. The report-builder skill in Anthropic's Small Business plugin notes that Zoho Books offers document-level reads with no profit-and-loss (P&L), cash-flow or aging report endpoints. Metrics are assembled from lists, and the report says so. "Net income" is invoiced revenue minus recorded expenses and is labelled as such. A true P&L comes from the Reports export.

Payroll expense is affected too. With no P&L to read, it is not available from Zoho Books, so it has to come from the payroll connector (`month-end-prep` Step 5a) or from an export.